**`servers of another release are still running`**

The log message `servers of another release are still running` means that self-hosted Claude Managed Agents refused the database migration, and the database is unchanged. Repeat the upgrade from the step that stops running work, and make sure that every server stops. If a server didn't shut down cleanly, wait 20 seconds, because it counts as running until then.